**I keep looking for a tool runner constructor directly on the Anthropic Go client and can't find one for Managed Agents sessions. Where does it live?**

It sits on the session events service, under the `Beta` namespace. For Claude Managed Agents, call `NewToolRunner` with a context, the session ID and an `anthropic.SessionToolRunnerOptions` value, then defer `Close`:

```go
runner := client.Beta.Sessions.Events.NewToolRunner(runCtx, session.ID, anthropic.SessionToolRunnerOptions{
    Tools:   []anthropic.BetaTool{runTests},
    MaxIdle: anthropic.Ptr(time.Duration(0)), // no idle timeout
})
defer runner.Close()
```

`runTests` stands for a tool built with `toolrunner.NewBetaToolFromJSONSchema`, and `runCtx` is a cancellable context shared with your event loop. The runner executes allowed custom tool calls and sends their results, but your loop still handles confirmations and the agent's messages. Stay on the latest SDK, since an older runner can run a denied call.